A tabletop game companion app sends its whole rulebook to Claude as a cached system prompt. Players ask a rules question, play for half an hour, then ask another. The Ruby developer behind it wants the cached rulebook to last through those gaps, and has been considering a background job that sends dummy requests to keep it around.

Prompt caching on the Claude API lets a request ask for a 1-hour TTL (time to live, meaning how long the cache entry lasts). In the Anthropic Ruby SDK, add `ttl: "1h"` to the `cache_control` hash. The type remains `"ephemeral"`.

```ruby
message = client.messages.create(
  model: :"claude-opus-5-6",
  max_tokens: 16000,
  system_: [
    { type: "text", text: rulebook,
      cache_control: { type: "ephemeral", ttl: "1h" } }
  ],
  messages: [{ role: "user", content: "Can I trade on another player's turn?" }]
)
```